**Frontmatter requirements in claude-for-legal**

Frontmatter in the `claude-for-legal` repository has required fields that depend on the kind of file. Every `agents/*.md` file needs both `name` and `description`. Every `skills/<name>/SKILL.md` needs `description`, and so does every `commands/*.md`. A description that spans several lines can be written with a `>` block scalar. That form is accepted, since `claude plugin validate` parses it correctly.